**A conversation at onboarding: learning the advisor tool's fine print**

A new engineer is studying Claude Platform's advisor tool, which lets an executor model consult a higher-intelligence advisor model during generation. A colleague answers her questions.

**Priya:** Why do our Messages API calls send `advisor-tool-2026-03-01`?

**Tom:** That's a beta header. Those give access to experimental features and new model capabilities before they join the standard API. The advisor tool is in beta, and this header turns it on for the Messages API.

**Priya:** I read that it's eligible for zero data retention. Does that apply to those calls?

**Tom:** Yes, the status covers `/v1/messages` with the `advisor` tool. Restrictions apply to Covered Models, though. Claude Opus 5.6 is an example: it requires 30-day data retention unless the organization qualifies to use it with zero data retention, even as the advisor. Without that, the request fails.

**Priya:** Then I'd guess it's HIPAA eligible too.

**Tom:** It isn't. For that same endpoint the HIPAA status reads "Not eligible." The two statuses are separate, so a developer whose workload needs HIPAA eligibility can't get it from the advisor tool, whatever the zero data retention status says.

**Priya:** We also run on Claude Models on Google Cloud (Anthropic managed). Are the Mythos models listed there?

**Tom:** Three are, for the Messages API in beta: Claude Mythos 5.2, Claude Mythos 5.1 and Claude Mythos 5. Their Fable counterparts are listed too, namely Claude Fable 5.2, Claude Fable 5.1 and Claude Fable 5.

**Priya:** And Claude Mythos Preview?

**Tom:** Not on Google Cloud. For the advisor tool, you'll find it listed under the Claude API.